**`CLAUDE_CODE_DISABLE_CRON`**

`CLAUDE_CODE_DISABLE_CRON`, when set to `1`, disables session-scoped scheduled tasks in Claude Code. Both the `/loop` skill and `CronCreate` become unavailable. The environment variable also affects work that was scheduled earlier: any already-scheduled tasks stop firing, and that includes tasks that are already running in the middle of a session.

```bash
export CLAUDE_CODE_DISABLE_CRON="1"
claude
```